**Q: What is the corporate-legal plugin in Anthropic's claude-for-legal repo, and what kinds of work does it cover?**

`corporate-legal` is the Corporate Counsel Plugin in Anthropic's claude-for-legal GitHub repository. It supplies workflows for in-house corporate counsel in four practice areas, which the plugin treats as modules: M&A deals, board and corporate secretary work, public company governance, and entity management. You don't have to take all four. Each user activates only the modules that apply to their role, so a lawyer who handles only acquisitions can turn on M&A and leave the other three off. The plugin's setup interview follows the same structure, asking targeted questions for each active area and writing only the relevant sections to the user's practice profile.